**Getting Claude's help to build an MCP server**

A developer who would like guided, interactive help creating a Model Context Protocol (MCP) server for Claude can get it inside Claude Code. The help spans three stages, namely building the server, testing it, and packaging it, and it draws on the Claude docs for reference. It comes from installing an official plugin found under `plugins/` in the GitHub repository `anthropics/claude-plugins-official`, and the plugin's name is `mcp-server-dev`.